**Is there any cloud where Claude's task budgets have already left beta? We'd pick a provider based on that.**

There isn't one, so beta status won't separate the providers. Task budgets, which give Claude an advisory token budget for a full agentic loop, are in beta on all five platforms that support them:

- Claude API
- Claude Platform on AWS
- Claude Models on Google Cloud (Anthropic managed)
- Claude Models on Google Cloud (Google managed)
- Microsoft Foundry

Both Google Cloud options are covered, whether Anthropic or Google manages the models. The feature's beta header is `task-budgets-2026-03-13`, and you also need a supported model, for example `claude-opus-5-6`, `claude-sonnet-5-6` or `claude-haiku-5-5`.